**Recognizing an MCP enum that carries `enumNames`**

A string schema in the Model Context Protocol (MCP) may list values in `enum` and put their display titles in a second array:

```json
{
  "type": "string",
  "enum": ["s", "m"],
  "enumNames": ["Small", "Medium"]
}
```

That second array, `enumNames`, is optional and non-standard, while `title` and `description` are the other optional fields of this form. SEP-1330 (created 2025-08-11) typed this earlier shape as `LegacyEnumSchema`. Removal of the interface in a future version was announced in its doc comment, which recommends `TitledSingleSelectEnumSchema` in its place. SEP-1330 omits changes made after it was finalized, so the current MCP specification decides what applies.